**Claude Security and the time from scan to shipped fix**

Claude Security is an Anthropic product for finding and fixing security problems in code. Anthropic describes its purpose through a single measurement. On the page for its webinar "Claude Security: Putting Claude to Work for Defenders", the company states: "The metric that matters for security teams today is time from scan to shipped fix." According to Anthropic, Claude Security is built around closing that gap, meaning the interval between scanning code and shipping the correction.

The product's work falls into three stages. In the first, Claude Security scans a codebase the way a security researcher would. In the second, it validates each finding, that is, each issue the scan reports, before the finding reaches the security team. In the third, it generates a targeted patch, which the team can open and work through in Claude Code. The sequence therefore begins with a scan and ends with a proposed code change in the team's hands.

Anthropic also gives an account of where the product comes from and whom it was made for. The company says that Claude Security connects to its safety research. It says as well that it built for defenders first and put these capabilities in defenders' hands first, and the webinar's title reflects that emphasis.